**Meeting notes: preparing the monthly Claude report**

The company has a Claude Console organization (for building with the Claude API), a Claude Enterprise organization (for Claude apps such as claude.ai), and one team that uses Claude on a cloud platform.

**Item 1: API consumption and spending.** Finance asked where the figures come from. The Claude Console has two pages that show what the Console organization uses and spends: the Usage page at platform.claude.com/spending/api-usage and the Cost page at platform.claude.com/spending/cost. Action: Dele will read both for the report.

**Item 2: How staff use Claude.** This question concerns the Enterprise organization, so it is answered in claude.ai. The Analytics dashboard at claude.ai/analytics shows how people use Claude. Action: Mirela will summarize it in a separate part of the report.

**Item 3: The cloud team's user list.** Dele proposed checking who on that team is allowed to use Claude by looking at Console members. Correction recorded: on a cloud platform, the cloud account's own access controls, such as identity and access management (IAM), determine who can use Claude. Action: ask the owner of the cloud account.

**Item 4: The "data settings" row.** The draft for the Console organization had one row covering both residency and retention. The group agreed to split it, because the terms answer different questions.

| Term | Question it answers |
|---|---|
| Data residency | Where does inference run, and where is data stored? |
| Data retention | How long does Anthropic keep data? |

Zero data retention belongs in the second row, since it concerns duration, not location. Action: Mirela will rewrite the row as two.